The NIH-FDA Phase 2/3 clinical trial protocol template, included in the clinical-trial-protocol skill of Anthropic's anthropics/healthcare GitHub repository, rules out one particular ground for exclusion. In Section 5.2 Exclusion Criteria, which covers the characteristics that make an individual ineligible for study participation, it states: "Limited English proficiency cannot be an exclusion criterion." A protocol written from the template therefore does not list limited English proficiency among its exclusion criteria.